At a drone-survey company, a developer connecting the firm's own bucket to safeguards for a Claude flight-log analyzer is asked by her manager, "Anthropic's people look at whatever comes up, right?"

With customer-owned storage, that job falls to the company. Enterprise Frontier Safeguards (EFS), in beta on Claude Platform, needs Anthropic Human Review to be off when the customer's own bucket is used, so people at the organization must review Safety Cases themselves. Accepting the EFS terms enables an Organization Admin to turn Anthropic Human Review off.

The developer therefore names reviewers in the rollout plan, alongside the cloud admin who creates the bucket and the Organization Admin who connects it. The reviewers' work on Safety Cases comes after setup.